Four questions about returning users each have their own time window in the metrics-review skill from Anthropic's knowledge-work-plugins repository. A first experience good enough to bring someone back is checked the next day (D1), an established habit at one week (D7), long-term staying at one month (D30), and a durable user at three months (D90). All four are timeframes for retention, which the skill defines as the share of users starting in period X who remain active in period Y.